A grant-writing assistant advances a progress bar in fixed steps: first "draft evaluated", then "waiting for you". Now and then the second notice lands before the first, and the bar jumps backward.

Claude Managed Agents webhooks (beta on the Claude API and Claude Platform on AWS, header `managed-agents-2026-04-01`) don't guarantee delivery in the order events occurred. `session.status_idled` might arrive before `session.outcome_evaluation_ended` even if the outcome was produced first. Likewise, a `.deleted` event can arrive ahead of the `.archived` event for the same resource.

Use each event as a prompt to look up the resource, and set the display from what comes back. In Python, for a session event:

```python
session = client.beta.sessions.retrieve(event.data.id)
```

The fetched session drives the progress bar, whatever sequence the events arrived in. Deletion events leave no object to fetch and are final.